# Paused Deployments in Managed Agents

A deployment in the Claude API's beta Deployments API has a lifecycle status, described by the type `BetaManagedAgentsDeploymentStatus`. The type admits two values:

```
BetaManagedAgentsDeploymentStatus = "active" or "paused"
```

Two endpoints deal with pausing, one in each direction. The first pauses a deployment and the second unpauses it, with `{deployment_id}` naming the deployment:

```
POST /v1/deployments/{deployment_id}/pause
POST /v1/deployments/{deployment_id}/unpause
```

The status says only whether a deployment is paused. The explanation belongs to a second type, `BetaManagedAgentsDeploymentPausedReason`, which is tied to the status by a strict rule: it is non-null exactly when `status` is `paused`. A paused deployment therefore always has a reason, and an active deployment never has one.

Reasons come in two kinds. `BetaManagedAgentsManualDeploymentPausedReason` is the manual kind, and `BetaManagedAgentsErrorDeploymentPausedReason` is the error kind.

Errors matter here because a deployment can be auto-paused, meaning that an error triggers the pause. The triggering error is described by `BetaManagedAgentsDeploymentPausedReasonErrorObject`, and it matches the `error.type` of the run that failed. This type is a union of 14 variants. Three of them cover an archived environment, an archived agent and an environment that was not found:

- `BetaManagedAgentsEnvironmentArchivedDeploymentPausedReasonErrorObject`
- `BetaManagedAgentsAgentArchivedDeploymentPausedReasonErrorObject`
- `BetaManagedAgentsEnvironmentNotFoundDeploymentPausedReasonErrorObject`

Eleven further variants complete the union.